Text fragments from an agent keep landing in the wrong place in Amara's newsroom drafting tool: some start a new block when they should extend the previous one. She needs a rule for deciding where each fragment goes.

The rule comes from the optional `index` number on a `content_delta` object (`BetaManagedAgentsDeltaContent`) in the beta Managed Agents Sessions API on the Claude platform. It says which entry in the previewed event's content array the fragment lands in. When the index is new, the client inserts the content as that entry. Otherwise, it appends the content to the existing entry.

```json
{ "type": "content_delta", "index": 0, "content": { "type": "text", "text": "Council " } }
{ "type": "content_delta", "index": 0, "content": { "type": "text", "text": "votes" } }
```

Here the first fragment creates entry 0 and the second extends it, which gives "Council votes".